Hércules Gimenes, a Software Engineering Lead at Brex, told Anthropic for its October 30, 2025 article that Claude Code, Anthropic's agentic coding solution, improves his understanding of problems rather than saving him time. "I don't think I save time using Claude Code," he said. "I refine the problem itself much more. You can try three approaches for the same problem during the same amount of time, and after the third approach, you have a much clearer understanding and a much cleaner interface."